**Q: What does the `/legal-clinic:build-guide` interview cover, and in what order?**

A: This skill, from the legal-clinic plugin in Anthropic's claude-for-legal repository, walks the supervising attorney through six topics in a fixed sequence:

1. Practice area
2. Intake questions
3. Pedagogy posture, meaning how much the skills do versus how much the student does, set as assist, guide or teach
4. Review gates, which route items to the supervisor
5. Cross-plugin checks, which wrap other plugins' skills in a supervision layer
6. Local rules

The answers go into a practice-area guide, which the plugin's student-facing skills read before producing output.